The platform team at an insurance broker already has a small program that fetches a Microsoft Foundry credential and prints it out. Ingrid, setting up Claude for the team, is looking at the first field of the setup form and is unsure which option matches that program.

In Claude Desktop on 3P, the **Foundry credentials** card of the in-app configuration window has a **Credential kind** field, with one value for each authentication approach:

| Approach | Credential kind |
| - | - |
| API key, shared and long-lived | **Static API key** |
| In-app Entra ID sign-in, per user | **Interactive sign-in** |
| Credential helper | **Helper script** |

A credential helper is an executable that prints the credential to stdout at runtime, which describes Ingrid's program. She sets **Credential kind** to **Helper script**. The card is reached through **Developer > Configure Third-Party Inference…** with **Inference provider** set to **Foundry**.